The value of `mcp_server_name` has to equal the `name` of one server in the agent's `mcp_servers` array. In Claude Managed Agents (beta), this field sits on an `mcp_toolset` entry and ties the toolset to a declared MCP server. Both places read `"github"` in these Python arguments to `client.beta.agents.create`:

```python
mcp_servers=[
    {"type": "url", "name": "github", "url": "https://mcp.example.com/github"},
],
tools=[
    {"type": "mcp_toolset", "mcp_server_name": "github"},
],
```